**Choosing a tool in the Cloudinary Asset Management MCP Server**

The Cloudinary Asset Management MCP Server can be added to Claude from its Claude marketplace listing, which is titled Cloudinary Asset Management. This guide matches common aims to tool names from that listing. An asset here means an image, video, or file managed in Cloudinary.

*If the aim is to see what exists,* start with the four listing tools. Three of them are named for a kind of asset: `list-images`, `list-videos`, and `list-files`. The fourth is `list-tags`.

*If the aim is to find something,* three search tools are on offer. Two are named for assets, `search-assets` and `visual-search-assets`, and the third, `search-folders`, is named for folders.

*If the aim is to arrange folders,* the server manages them with `create-folder`, `move-folder`, and `delete-folder`.

*If the aim is to link or unlink assets,* the server manages relations between assets with a pair of tools, `create-asset-relations` and `delete-asset-relations`.

*If the aim is to transform an asset,* the tool carrying that name is `transform-asset`.

*If the aim involves an archive, a backup, or usage,* the matching names are `generate-archive`, `download-asset-backup`, and `get-usage-details`, in that order.

The server also includes a tool named `get-tx-reference`, which the listing places directly before `transform-asset`.